A value that is already validated and carries your Zod schema's type is what TypeScript code gets back from a structured outputs request to Claude. Two steps of the Claude TypeScript SDK lead there. Transforming the Zod schema is handled by `zodOutputFormat()`. Checking Claude's JSON reply and parsing it is handled by `client.messages.parse()`. The finished object sits on the response as `parsed_output`.

```typescript
const ReviewSchema = z.object({ product: z.string(), positive: z.boolean() });

const result = await client.messages.parse({
  model: "claude-opus-5-6",
  max_tokens: 1024,
  messages: [{ role: "user", content: "Classify: I love this kettle." }],
  output_config: { format: zodOutputFormat(ReviewSchema) }
});

const review = result.parsed_output;
```